**Half a reply printed, then an error, and no second attempt**

*My Rust app showed two paragraphs of Claude's answer and then bailed out with an error. I was counting on the SDK to try again by itself. Did I misconfigure something?*

What you saw is expected behavior. The Claude API Rust SDK doesn't retry a stream after the stream has started. Once `create_stream()` is delivering events, a failure reaches your code, here through the `?` on `try_next()`:

```rust
while let Some(event) = stream.try_next().await? {
    if let Some(text) = event.text_delta() {
        print!("{text}");
    }
}
```

An API error in the middle of a stream is `anthropic::StreamError::Event`, which has a `kind()` method. If you want another attempt, your application has to make it.